**Q: I'd love for my agent to run every morning without me kicking it off. Does Claude Managed Agents have anything for that, or do I need my own cron job?**

Claude Managed Agents (beta) covers this with scheduled deployments, which provide recurring agent runs on a cron schedule, meaning a time-based schedule that repeats. Scheduled execution is one of the workloads the product is best suited for, alongside long-running tasks and stateful sessions.

A daily morning run, such as an agent that compiles a summary each day, is the kind of recurring work this feature handles. The name to look for is "scheduled deployments," and it puts the recurring schedule within Managed Agents itself.